A sales operations analyst never closes Claude Desktop. One morning she returns from getting coffee and finds that the app has restarted itself.

Her employer runs Claude Desktop 3P from the Enterprise Admin Console, the Anthropic-hosted site that holds the organization's settings, and an administrator had saved a change that needs a relaunch. For such changes, the user has 24 hours to relaunch. After that, the app requires a restart and restarts itself after 2 minutes of inactivity. In Claude Desktop 20.12914.0 or later, this restart can wait up to six hours longer for the user's unfinished work.

To choose the moment herself, she can relaunch at a convenient time within the 24 hours. Administrators can change that period with **Configuration relaunch window** on the **Telemetry & updates** page.